**Q: I put one extra line in the compaction `instructions` field, assuming it gets appended to Anthropic's built-in summary prompt. That's how it works, right?**

It isn't appended. In the Claude API's `compact_20260112` compaction edit, which swaps older conversation turns for a summary, the `instructions` parameter completely replaces the default summarization prompt. Once you supply your own text, none of the default wording is used, and you are responsible for the full framing.

The default prompt explains that the summary provides continuity for a future context, asks for state, next steps and learnings, and requires a `<summary></summary>` block. If you want any of that, write it into your own instructions alongside your extra line. A research agent's version could begin "Summarize this research agent transcript," list what to preserve, and end with "Wrap the summary in <summary></summary>."